`code-execution-2025-05-22` looks much like a tool type but is a beta header, and it accompanied the legacy `code_execution_20250522` version of Claude's code execution tool, which ran Python only. The current generation has no counterpart to it. Claude API requests that use `code_execution_20250825`, `code_execution_20260120` or `code_execution_20260521` require no beta header at all, so the tool definition in the request's `tools` list is what makes the sandbox available to Claude.